**Our Claude Code usage report shows `"amount": 186, "currency": "USD"` for one person on one day. Did somebody really spend $186?**

That figure means $1.86. In the Claude Code Usage Report (beta endpoint `GET /v1/organizations/usage_report/claude_code`), `estimated_cost.amount` inside each `model_breakdown` entry is expressed in minor currency units, which for USD are cents.

```json
"estimated_cost": {
  "amount": 186,
  "currency": "USD"
}
```

By the same rule, an entry with `"amount": 42` and `"currency": "USD"` is $0.42, not $42. Divide USD amounts by 100 before showing them as dollars on a dashboard. A record containing both of those entries adds up to 228 cents, or $2.28. Keep in mind that the field is an estimated cost for using that model.